**How does retention differ if I run async tools with or without a message thread?**

Without a thread, async tools on the Claude Messages API add no storage of their own. The feature, which lets you answer a slow call with `status: "running"` and send the outcome later, is eligible for zero data retention (ZDR), although restrictions apply to Covered Models.

On a message thread the picture changes, because message threads aren't ZDR eligible. The thread has its own retention, and that retention covers the entire conversation. Calls that are still running are part of that conversation, so they fall under the thread's retention too. The ZDR eligibility of async tools doesn't carve out an exception for running calls on a thread.